**Q: Where does the Claude Code advisor actually run? And is it limited to people who pay per token through the API?**

The advisor, a second model that Claude consults at key points in a task, runs server-side on Anthropic's infrastructure as a server tool. The consultation happens on Anthropic's side and not on your machine.

It isn't limited to API billing. Both subscription accounts and API-billed accounts can use it. Two cautions apply before you build a workflow around it. Its behavior, pricing, and availability may change, and the feature is deprecated in Claude Code, with turn-off dates in January 2027.